Running a Python or TypeScript SDK client for the Claude API without any credential fails locally: nothing is sent, and a handler for 401 has nothing to catch. Requests that do reach the API with a credential problem behave differently. A badly formatted key, a key that was deleted or revoked, or a request carrying neither an `Authorization` header nor an `x-api-key` header gets HTTP 401 with the error type `authentication_error`.